The `setup` component of the tunnel stack, the software deployed for MCP tunnels in Claude Enterprise, stores the domain and ID values. Those stored values are not permanent: if either the domain or the ID turns out to be wrong, it can be corrected after setup has run. The reference topic called Wrong domain or ID deals with fixing the value that setup saved.